The exclusions of Inference hooks file checks (beta, Claude Enterprise), which let an AI security server allow or deny claude.ai uploads, include the following. Each isn't checked, or isn't always checked:

* The Files API
* Cloud sessions, including a chat that continues as one
* Claude Tag and Claude in Chrome
* Files that Claude moves from a linked computer
* Files from Slack, Microsoft Teams, Discord or email
* Meeting content